**`claude-haiku-5-5` and `claude-opus-5-6` in one research team**

`claude-haiku-5-5` is the model of the "Web researcher" worker, and `claude-opus-5-6` is the model of the "Research lead" that plans and synthesizes, in a two-tier research example for Claude Managed Agents (beta). Both come from `client.beta.agents.create(...)`. The worker is created first, because the lead's roster of agents it may delegate to refers to `worker.id`. This Python sketch leaves out `description`, `system` and `tools`:

```python
worker = client.beta.agents.create(name="Web researcher", model="claude-haiku-5-5")

lead = client.beta.agents.create(
    name="Research lead",
    model="claude-opus-5-6",
    multiagent={"type": "multiagent_20261001",
                "subagents": {"type": "enabled", "predefined_agents": [worker.id, {"type": "self"}],
                              "inline_agents": {"type": "disabled"}},
                "workflows": {"type": "enabled", "predefined_agents": [worker.id],
                              "inline_agents": {"type": "disabled"}}},
)
```